A brewery's batch-logging agent runs with `thinking.type` set to `"between_tools"` on a model that accepts that value and has preserved thinking. Compaction isn't usable in this deployment, so the developer removes old screenshots from the computer use history, and he was counting on the Claude API to discard the reasoning that this removal invalidates.

The API option for that, setting `thinking.block_binding.prefix_mismatch_behavior` to `"drop_block"`, doesn't work with `"between_tools"`, and it doesn't work with `"disabled"` either. His application has to do the cleanup:

1. Find the earliest screenshot being pruned.
2. Remove every `thinking` block that comes after it.
3. Remove every `redacted_thinking` block that comes after it.

Both block types must go, since a request that includes invalidated blocks can get a 400 error. Claude then proceeds without that reasoning, possibly spending more output tokens. Pruning several screenshots at once avoids invalidating the prompt cache on every turn.